**Putting an EFS Cloud Storage bucket to use**

Enterprise Frontier Safeguards (EFS) customer-owned storage, a beta feature of Claude Platform, keeps a workspace's Sealed Safety Data in a bucket in your own cloud account. A Google Cloud Storage bucket takes effect one workspace at a time. In the Claude Console, you select it for each workspace once it passes **Test setup**. With the Admin API, you attach it to each workspace once it is activated. EFS always runs with Anthropic Human Review off, which leaves the review of Safety Cases to your own team.